Whatever an agent looked like at version 4 in Claude Managed Agents is what version 4 will keep describing. A later change to its tools or description cannot be written back into that entry; the change lands as a newer version, created by the update call `POST /v1/agents/{id}`. Editing a past version is impossible because an agent's version history is append-only, which means it grows only by gaining new versions at the end.